On GitHub, anthropics/claude-quickstarts is the repository that holds the Quickstarts for Claude Platform. Its full address is https://github.com/anthropics/claude-quickstarts. A Quickstart is an application with two defining traits: it was built with the Claude API, and it can be deployed. Claude Platform lists the Quickstarts among its learning resources.